# Worked example: Google hosts for Claude Desktop on 3P

An admin deploys Claude Desktop on third-party (3P) with the standard installer, chooses Google Cloud's Agent Platform as the inference provider, and selects the `eu` multi-region. `inferenceVertexBaseUrl` isn't set. Which provider hosts and always-required hosts go on the perimeter firewall?

**Inference host.** Conversation content goes to the provider's model inference host, which on Agent Platform depends on the region:

| Region | Host |
| - | - |
| Single region | `<region>-aiplatform.googleapis.com` |
| `global` | `aiplatform.googleapis.com` |
| `eu` multi-region | `aiplatform.eu.rep.googleapis.com` |
| `us` multi-region | `aiplatform.us.rep.googleapis.com` |

The third row applies. Setting `inferenceVertexBaseUrl` would replace it with that URL's host.

**Auth hosts.** Four more hosts handle Google auth token exchange.

**Always-required host.** Standard-installer devices need `downloads.claude.ai` under any settings. It supplies the VM workspace bundle and Claude CLI binary, fetched in the background or at session start, plus the Claude Code model catalog, signed picker metadata that is polled every 5–15 minutes.

The result so far:

```text
aiplatform.eu.rep.googleapis.com
oauth2.googleapis.com
sts.googleapis.com
accounts.google.com
iamcredentials.googleapis.com
downloads.claude.ai
```

Settings and optional features can add further hosts to this list.

**Variation.** Suppose the admin picks the other Google provider, Google Cloud (Anthropic managed). The first line becomes `claude.googleapis.com`, which serves both model inference and the model list. The four auth hosts remain, and they also cover token exchange from a helper script that runs `gcloud`.